`input_json_delta` is the `delta` type that carries a tool's input in a streamed Messages API response. It appears inside `content_block_delta` events, each with a `partial_json` string holding the next piece of the input. A piece can end anywhere, including partway through a key or a value:

```json
{"type": "content_block_delta", "index": 0,
 "delta": {"type": "input_json_delta", "partial_json": "{\"project_"}}
{"type": "content_block_delta", "index": 0,
 "delta": {"type": "input_json_delta", "partial_json": "id\": \"MEG-2"}}
{"type": "content_block_delta", "index": 0,
 "delta": {"type": "input_json_delta", "partial_json": "026-0142\"}"}}
```